`InputRequiredResult` is what a Model Context Protocol (MCP) server returns on Streamable HTTP, revision 2026-07-28, when it needs something from the client: sampling, elicitation or roots. The result contains `inputRequests`, for example an `elicitation/create` entry when user input is needed. The server does not issue a JSON-RPC request of its own for this. The mechanism is part of Multi Round-Trip Requests (MRTR), and it differs from Streamable HTTP in versions `2025-03-26` through `2025-11-25`, where servers could send such requests on Server-Sent Events streams.